**Add Project Tag Value**

Add Project Tag Value, in the Claude API's beta Organization endpoints, puts a value on a project tag key's list.

```
POST /v1/organizations/apps/project_tag_keys/{project_tag_key_id}/values
```

If the value is already on the list, the endpoint returns it unchanged. That holds for archived values too: an archived value stays archived after the request. For this reason the caller should check `archived_at` in the response.